A site reliability engineer at a media company already watches servers in Grafana and does not want a separate screen just for video call quality. He asks whether Zoom's call data can go where the team already looks.

It can. The QSS monitoring use case in the partner-built Zoom plugin for Claude says that data from Zoom QSS (Quality of Service Subscription) can be integrated with Splunk, Datadog, Grafana, custom dashboards and ITSM (IT service management) tools. QSS data arrives as webhook events, and the plugin's example handler shows the general pattern: it receives an event, extracts metrics such as bitrate, latency, jitter and packet loss, and passes them to a monitoring dashboard. Grafana is on the list, so the engineer's existing tool is a named option.